**A bare "Bad Request" from an MCP tool**

An MCP tool that answers with only "Bad Request" or "Internal Server Error", giving no detail, will fail review for Anthropic's connector directory. Quietly taking invalid data isn't acceptable either: the server should validate what it receives and reply with an error message that the caller can act on. Calls with valid parameters have to succeed, and that holds for every tool on the server. These expectations belong to the directory's functional quality criteria.